After upgrading a dependency, Tomás has to revisit the part of his tutoring app that logs why Claude declined a request. His TypeScript code uses the beta types and reads the refusal's fields straight off the object that explains why a response stopped, assuming that the object always describes a refusal.

That assumption ended with version 1.25.0 of the Anthropic TypeScript SDK, released on 2026-12-22. In the beta types, `stop_details` became a union, meaning a value that can take one of several shapes. A refusal is only one of them, and the same release added `schema_enforcement_failed` to the beta `stop_details` types. Tomás fixes his logger by checking the type of `stop_details` first and reading the refusal's fields only when the type shows a refusal. The release described this change for the beta types, which are the ones his app uses.